Plugins and plugin marketplaces gained support outside beta in version 2.22.0 of the Anthropic Go SDK, released on 2026-12-14. The beta plugins methods stopped sending `ce-plugins-2026-09-01`, a beta header the API no longer needs. The beta method that writes a plugin's installation setting was renamed as well, from set to update, which is the name it has outside beta.